Calling `handle_item()` hands one claimed work item to the SDK's self-hosted worker for Claude Managed Agents (beta). Within that call, the Python SDK downloads the agent's skills, runs the tool calls, and posts the results back, and then the method returns. TypeScript offers the same behavior as `handleItem()` and Go as `HandleItem()`. A webhook handler built on these methods writes none of those three jobs itself. One exception applies: on Claude Models on Google Cloud (Anthropic managed), implement your own worker in place of the CLI or SDK worker.